Opus 5.5 at low effort with fast mode was the model, effort and speed chosen for both products in the Claude Cookbook latency optimization eval (November 2, 2026), a chat agent and a phone line. Their agent loops differed. The chat agent added prefetch of the first lookup and bigger result pages, while the phone line pick used neither. The phone line is judged on its first token and the chat agent on the whole task, and the cookbook concluded that no configuration is universally fastest.